**Code review: a tool approval handler for Claude Managed Agents (TypeScript)**

In Managed Agents, a client answers a tool call that needs approval by sending `user.tool_confirmation`. The submitted handler is shown here. `alwaysAskTool(event)` is the author's own helper, which looks up whether the tool was configured as `always_ask`.

```ts
for await (const event of stream) {
  if (event.type === 'agent.tool_use' && alwaysAskTool(event)) {
    await client.beta.sessions.events.send(session.id, {
      events: [{ type: 'user.tool_confirmation', tool_use_id: 'toolu_...', result: 'allow' }],
    })
  }
}
```

**Wrong gate.** Looking up the configured policy misses tools under `auto` when the server made no determination. Test `event.evaluated_permission === 'ask'`, which covers that case as well as `always_ask`.

**Missing event types.** MCP and custom tool calls can need approval too, so match `agent.mcp_tool_use` and `agent.custom_tool_use`.

**Wrong identifier.** `tool_use_id` takes the tool-use event's own `id`, usually of the form `sevt_...`. A `toolu_...` value does not belong there.

**No decision.** `result` accepts `'allow'` or `'deny'`, and this code only ever allows. Write an `approve()` function that asks a person or applies your own rule, and that denies when nobody is attending. On a denial you may add `deny_message`, which reaches the agent and explains the refusal. It goes only with `result: 'deny'`.

Revised version:

```ts
for await (const event of stream) {
  if (
    (event.type === 'agent.tool_use' || event.type === 'agent.mcp_tool_use' || event.type === 'agent.custom_tool_use') &&
    event.evaluated_permission === 'ask'
  ) {
    await client.beta.sessions.events.send(session.id, {
      events: [{
        type: 'user.tool_confirmation',
        tool_use_id: event.id,
        result: (await approve(event)) ? 'allow' : 'deny',
      }],
    })
  }
}
```